**Customer-managed encryption key: effect across Claude Tag event types**

A customer-managed encryption key reduces the detail in Claude Tag's Activity Feed events, and the same reduction applies when the organization couldn't be checked for such a key. Credential events and rule events retain their IDs, but fields such as `updated_fields`, `hosts`, and `methods` are empty regardless of the change. On the Bundle event `ccr_agent_proxy_profile_updated`, `plugin_ids_incomplete` is `true`, and both `plugin_ids_added` and `plugin_ids_removed` can be empty. The Claude Tag API is in beta for Claude Enterprise organizations only.